Reviewing a pull request for a veterinary clinic's MCP server, Ingrid notices that the new tool for listing appointments contains paging code pasted from the tool for listing pets, along with its own copy of the login check. She wants a clear rule to cite.

Anthropic's mcp-builder skill, in the anthropics/skills repository, gives one in its Node/TypeScript guide for projects already on v1 of the TypeScript SDK: "NEVER copy-paste similar code between tools." The threshold it sets is two. Anyone who finds themselves writing similar logic twice should extract it into a function. It lists pagination, filtering, field selection and formatting as common operations that should be shared, and says authentication and authorization logic should be centralized.

Under those rules, Ingrid asks the author to move the paging logic into one function that both tools call and to keep the login check in a single place.